**`/resume` in Claude Desktop Code**

The `/resume` command was added to Code in Claude Desktop v1.40609.0 (2026-08-27). It searched the Claude Code sessions that had been started from the terminal on the same computer and let the user continue one of them in the desktop app. The continued session stayed on the same transcript that the terminal session had used.

```
/resume
```